**Claude Opus 5.6 thinking blocks after a switch to another model**

Thinking blocks written by Claude Opus 5.6 hold reasoning that does not carry over to any other model. The limit has no exception for a rollback to a previous model, nor for a refusal fallback, where a declined request is retried on a different model. The loss is not permanent, though. When the conversation returns to Claude Opus 5.6, that model reads its own blocks again.